**Decision Guide: Does the Study Need a DSMB?**

This guide follows the safety oversight guidance of the clinical-trial-protocol skill in Anthropic's anthropics/healthcare repository, which drafts preliminary protocols for device and drug trials. A DSMB is a data and safety monitoring board, and the skill pairs the term with SMC, a safety monitoring committee.

**Step 1. Check the triggers.** According to the skill, a DSMB/SMC is required for:

- high-risk studies with mortality/morbidity endpoints
- serious toxicities
- vulnerable populations
- blinded trials with interim analyses
- large multi-site trials
- NIH-funded studies, on a risk basis

One is not required for low-risk, short-duration, small studies with internal monitoring.

**Step 2a. If a board is needed, define it.** It consists of 3-7 independent experts (clinical, biostatistician, ethicist) working under a formal charter. Meetings are quarterly, semi-annual or annual, with unblinded data seen in closed sessions and blinded data in open ones. Members review unblinded safety and efficacy data, weigh benefit-risk, evaluate stopping rules, and recommend that the study continue, be modified or be terminated.

**Step 2b. If no board is needed, assign the work.** The medical monitor or sponsor performs internal monitoring with periodic safety review, and the institutional review board (IRB) reviews at continuing review. Where a study has a medical monitor, that person evaluates the stopping rules in the absence of a DSMB, in addition to reviewing serious adverse events (SAEs) and causality, making dosing decisions and holding emergency unblinding authority.

**Step 3. Write the stopping rules.** There are three kinds. Safety rules cover excess SAEs, specific Grade 4 toxicities or deaths above thresholds that each protocol fills in. The futility rule is conditional power below 20%. The efficacy rule is crossing a pre-specified boundary. Any planned interim analyses are the biostatistician's task.